Inside a terminal client for chess analysis, a watchdog logs "empty stream" whenever a streamed response ends without delivering an incremental piece of text. It fires every time the client has Claude condense a long post-game discussion.

Nothing is missing from those streams. On-demand compaction, a beta feature of the Claude API (header `compact-2026-09-04`), delivers its result whole when streamed. The sequence is:

1. One `content_block_start` event containing the entire `compaction` block, meaning the summary text and its signature.
2. A `content_block_stop` event.

No `content_block_delta` event is sent at any point. The client should take the block from `content_block_start` and exempt these requests from the watchdog. It also cannot assume that the stop event comes immediately after the start event, because `ping` events may turn up before the pair or between the two.